# Troubleshooting the Claude Messages API: four common surprises

**A request that ends with an `assistant` message returns a 400 error.**
Ending the `messages` array of `POST /v1/messages` with partial `assistant` content is called prefill: the response picks up right where that content stops, which constrains part of the answer. Some models don't support prefill, and they reject such a request with a 400. This final message triggers the error on those models:

```json
{"role": "assistant", "content": "The best answer is ("}
```

Remove the trailing `assistant` message, or use a model that supports prefill.

**`usage.output_tokens` is larger than `max_tokens`.**
This can be correct. The `max_tokens` cap counts per call to the requested model, and a request that uses server tools may call the model several times, so the reported total can pass the cap.

**You are unsure what to put in `anthropic-workspace-id`.**
Only credentials able to act on more than one Workspace need this header, whose value is a Workspace ID like `wrkspc_011CZkZaBF1tNoB5wlCeusgy`. For a credential that belongs to a single Workspace, omit the header or make sure that it names exactly that Workspace, since a match is required.

**A `search_result_location` citation seems to point at the wrong result.**
Check how you count. `search_result_index` starts at 0 and runs over every `search_result` content block in the request, in the order they appear across messages and tool results. It has its own count, separate from `document_index`, and it skips results from server-side web search.